**Q: I heard SEP-1330 removed `enumNames` from MCP enums altogether. Did my old schemas lose their definition?**

No. SEP-1330, the Model Context Protocol (MCP) elicitation enum proposal created on 2025-08-11, kept the old form in its meta-schema as `LegacyEnumSchema` for backwards compatibility. That definition requires `enum`, an array of strings, and `type`, fixed to `"string"`. It optionally accepts `title`, `description` and `enumNames`, a non-standard array of strings that supplies display names.

```json
{
  "type": "string",
  "enum": ["#FF0000", "#00FF00", "#0000FF"],
  "enumNames": ["Red", "Green", "Blue"]
}
```

Unlike the four new titled and untitled definitions, `LegacyEnumSchema` does not set `additionalProperties: false`. The SEP said `enumNames` would work until a protocol-wide deprecation strategy is implemented and this schema is removed, so check the current MCP specification for its status.